**Filter Plugin shares to groups only?**

*I only care about shares given to RBAC Groups. Do I have to fetch everything and filter it myself?*

No. List Plugin Shares, in the Claude Plugins API for Claude Enterprise organizations, has an optional `target_type` query parameter that returns only the shares with one kind of target. It takes one of three values: `organization` for shares with every member, `rbac_group` for shares with one RBAC Group, and `organization_member` for shares with one member. For your case:

```bash
curl "https://api.anthropic.com/v1/organizations/plugins/$PLUGIN_ID/shares?target_type=rbac_group" \
    -H 'anthropic-version: 2026-10-21' \
    -H "Authorization: Bearer $ANTHROPIC_API_KEY"
```